`/review-contract` is a command in the Legal plugin for Claude. It reviews a contract clause by clause against the negotiation playbook that the organization has configured, and it returns GREEN/YELLOW/RED flags along with specific redline suggestions. The plugin's `review-contract` skill is described as flagging deviations from the playbook, generating redlines and providing business impact analysis, for example on vendor or customer agreements. Licensed attorneys should review the results.